The HIPAA configuration is an organization setting on Claude Enterprise plans, applied by the Primary Owner, and it reaches Claude Code sessions in two ways. A running session that is in use picks it up within about an hour, with no restart needed. A restart is faster: quit any running session, open a terminal, and run the command below, and Claude Code fetches the configuration right away.

```bash
claude
```